Amazon Bedrock, Amazon Bedrock (bedrock-runtime), Claude Models on Google Cloud (Google managed), and Microsoft Foundry all provide Claude's multilingual support through the Messages API. Multilingual support is Claude's capability to process and generate text in many languages, and on these four platforms it is available for all models. The Messages API is the only API listed for it there; Managed Agents does not appear in their availability listing.